Kwame registered an OAuth app so his technical writers could ask Claude about source code. He left the permissions at their defaults and assumed that meant the writers' sessions could only look, not edit.

That assumption doesn't hold. With a client ID on the local GitHub connector in Claude Desktop on third-party inference, `scope` defaults to `repo read:org read:user`, and the `repo` OAuth scope grants read and write access to every repository the user can reach. To keep sessions read-only, Kwame should pair the broad scope with `readOnly`, which removes all write tools, or with a restrictive `toolPolicy`:

```json
{
  "name": "GitHub",
  "server": "github",
  "clientId": "OAUTH_APP_CLIENT_ID_FROM_STEP_1",
  "readOnly": true
}
```

To limit what the token itself can do, he can set a narrower `scope` list or use a GitHub App with minimal permissions, in which case `scope` is ignored.